**Server-side compaction and the compaction block**

Server-side compaction is the first-party compaction feature of Anthropic's API, used to keep long conversations going by summarizing the context window. According to the Claude Cookbook on context engineering (published March 20, 2026), it produces a compaction block, which the developer serializes back so the conversation continues. The default compaction prompt is not fixed: a developer can replace it to preserve what the agent needs. The cookbook also shows how to probe what survives the summary.